An automated repair assistant on Claude Haiku 5.5 runs a project's test suite. While it works, the user adds, "Also update the changelog before you finish." The developer wants that request delivered without restarting the turn.

With the Messages API on Claude Haiku 5.5 and Claude Sonnet 5.5, the way to relay it is a `text` block placed after the final `tool_result` in the `user` message that returns the tool output:

```json
{
  "role": "user",
  "content": [
    { "type": "tool_result", "tool_use_id": "toolu_01", "content": "12 passed, 0 failed" },
    { "type": "text", "text": "Also update the changelog before you finish." }
  ]
}
```

A system message is the wrong carrier on these two models. Both are trained against prompt injection through tool results and might disregard a system message that directly follows one, treating it as untrusted.